**Why one mod's band content hid another's in older Claude Code**

On some Claude Code releases, a mod that drew in the band above the prompt wiped out what mods running after it drew there, because the band held a single shared drawing. The compatible approach is for the `AbovePrompt` `ui.render` hook to call `await next(e)` and include the result as one of the children of a `Box` layout element that stays valid. Newer releases give each mod a row and don't draw other mods' rows through that child. The shared drawing applied to releases before v2.1.323.